When a Claude API application that sends `claude-sonnet-4-5` or `claude-sonnet-4-5-20250929` gets an error on all of its requests, model retirement explains it. Those two identifiers refer to a model that the Claude API stopped serving on November 30, 2026. Moving the application to Claude Sonnet 5.5 is the recommended fix. The retired model behind both identifiers is Claude Sonnet 4.5.